**Worked example: investigating a traffic drop with Windsor.ai for Web Analytics**

Suppose a site owner who uses the Windsor.ai for Web Analytics plugin in Claude suspects that visits have fallen. Traffic drops are among the topics that the plugin covers, along with AI assistant referral traffic, Core Web Vitals, and keyword rankings and backlinks. One possible sequence uses all four of its commands.

**Measuring the change.** The owner runs `/traffic-report`, which sets the last 30 days of website traffic against the 30 days before, by channel. It reports sessions, users, engaged sessions and key events.

**Locating the drop.** Next comes `/find-traffic-drop`, which finds the channel, source or landing page behind a drop in sessions or organic clicks.

**Examining organic search.** If organic clicks are the problem, `/seo-report` builds a report from Google Search Console. It lists top queries and pages, movers, and pages with high impressions and low CTR (click-through rate).

**Checking page performance.** Running `/page-speed-check` returns Core Web Vitals and the performance score for the site's top landing pages, drawn from PageSpeed Insights.

An investigation like this crosses several data sources, and the plugin includes `web-analytics-analyst` for such cases. It is a web analytics and SEO (search engine optimization) analyst for multi-step work across GA4 (Google Analytics 4), Search Console, Google Business Profile, Bing Webmaster Tools, PageSpeed Insights, and the SEO and product analytics tools.